**Zero data retention and allowed Claude Tag API methods**

Zero data retention is one example of a restricted compliance configuration, and such a configuration narrows what a Claude Enterprise organization can send to the Claude Tag API, the beta API for changing and auditing Claude's settings in Slack. The permitted HTTP methods shrink to two: `GET` and `DELETE`. Requests that use any other method are not available to that organization.